The head brewer at a craft brewery has authorized a fermentation-tracking agent to use her Slack. The Java service now has her tokens in memory and needs to hand them to the platform that runs the agent.

Claude Managed Agents keeps such tokens as an MCP OAuth credential inside a vault, a container that sessions attach. With the Anthropic Java SDK (beta namespace), build `CredentialCreateParams` from a `displayName` and an `auth` object, then pass it with the ID of an existing vault:

```java
var params = CredentialCreateParams.builder()
    .displayName("Alice's Slack")
    .auth(BetaManagedAgentsMcpOAuthCreateParams.builder()
        .mcpServerUrl("https://mcp.slack.com/mcp")
        .accessToken("xoxp-...")
        .expiresAt(OffsetDateTime.parse("2026-04-15T00:00:00Z"))
        .refresh(refreshParams)
        .build())
    .build();

var credential = client.beta().vaults().credentials().create(vault.id(), params);
```

The `auth` builder names the server, the access token, its expiry and the refresh details. `refreshParams` is a built `BetaManagedAgentsMcpOAuthRefreshParams`. The returned `credential.id()` is what a later update refers to.